**I build healthcare software and have long assumed that Anthropic makes you adopt Zero Data Retention before it will sign a BAA for the Claude Platform. Is that a condition?**

It is not. Healthcare customers on the Claude Platform can sign a BAA (business associate agreement) with no Zero Data Retention requirement. The Claude Platform is Anthropic's offering for accessing the Claude API and building products and agents on it. When you plan your build, check it against the HIPAA-ready feature set in the Messages API, which includes prompt caching, web search, and structured outputs. Anthropic says that coverage is expanding over time.